An operations lead at a logistics firm, Marcus, has a launch date for bringing AI agents into his department's work. His plan covers the announcement and the kickoff meeting, but nobody has asked whether the department's working habits suit agents at all.

The missing step appears in Claude Academy's course "Building Effective Human-Agent Teams." It advises a team to take an honest look at how ready it is before bringing in multiplayer AI, the course's term for agents taking part in a team's work. The reason is practical: understanding where the team stands helps it plan a successful multiplayer AI launch in the organization.

For Marcus, this means putting the assessment ahead of the launch. The course's organizational checklist gives him five questions to ask, covering open information, ownership, tools, checks on agent work, and a written goal.